Marcus, a deputy general counsel, is about to sign off on a feature release. The draft review cites a long-standing, familiar statute, and he asks whether he can skip checking that one.

He can give it lower priority, but he should still check it. In the launch-review skill of Anthropic's product-legal plugin (claude-for-legal repository), citations drawn from model knowledge fall into three tiers. The `[settled]` tag marks stable, well-known statutory and regulatory references that are unlikely to have changed. The skill's examples are FTC Act § 5, GDPR Art. 33 and CCPA § 1798.100.

The skill says a `[settled]` citation should still be verified before it is relied on to clear a launch, only at lower priority. Marcus can therefore start with citations tagged `[verify]` and `[verify-pinpoint]`, then confirm the `[settled]` ones before clearing the release.